To stop a duplicate Zoom webhook event from being handled a second time, an integration needs a key that identifies each event. Two choices are named in the Zoom plugin for Claude: deduplicate on `event_id`, or deduplicate on a composite key, meaning several fields combined, of `event`, `event_ts` and `meeting_uuid`. The plugin's guide "Automatic Skill Chaining: REST API + Webhooks", in anthropics/knowledge-work-plugins, lists this rule under the name idempotency among its failure-handling minimums.